**Somebody told me step one is tagging a claude.ai project, otherwise chat and session tag reports won't run. True?**

That's mistaken: tagged projects are optional. To run a Usage and Cost Analytics API report with chat and session tags (labels on chats, Claude Code sessions, and Cowork sessions outside projects), you complete the prerequisites for a report by project tag, which are access, a tag key such as `cost_code`, and an Analytics API key. One more requirement is a tag that members can add to chats and sessions. An owner enables that on the tags page in claude.ai by setting the tag's **Chats and sessions** setting to **Optional** or **Required**. The reports are in beta for eligible Claude Enterprise organizations.